Re-explaining the same context at the start of every conversation is a recurring cost when an agent handles similar tasks. The remedy is a write-then-reuse cycle: Claude Sonnet 4.6 works through a problem the first time and records the pattern, and a later session picks up that record and uses it right away, finishing sooner. A code review agent, for instance, can recognize a bug similar to one from a past review. This cycle, which makes an agent better at particular tasks as sessions accumulate, is provided by Claude's memory tool, `memory_20250818`.